**Recovering from an edited organization ID**

Editing the setup command can leave the external ID or role names wrong, and **Test setup** may then say "Anthropic could not assume the verify role". When the edit was to the organization ID, rerun the original command. Terraform may halt over the changed ID and will tell you what the command needs added. The rerun doesn't apply to a CloudFormation stack named differently from the one in the command. For Amazon S3 customer-owned storage in the Enterprise Frontier Safeguards (EFS) beta, that original command is in the Claude Console's **Connect storage** dialog.